A developer who sells a checkout plugin for online shops wants help finding weaknesses in his own code before attackers do. A colleague mentions a Claude model connected to defensive security, so he spends an afternoon in April 2026 looking for a sign-up button or a switch to turn it on.

The model his colleague meant was Claude Mythos Preview. Anthropic announced it on April 7, 2026 as a gated research preview for defensive cybersecurity work, as part of Project Glasswing. His goal matched the model's stated purpose, but the announcement set a firm condition: access was invitation-only. Doing defensive work did not by itself grant entry, and that explains the missing button. Unless he received an invitation, Claude Mythos Preview was not something he could build the plugin's security review around at that time.